The Flipsnack connector for Claude can update an existing flipbook collection in a user's Flipsnack account. It changes the collection's title, description, visibility and display settings. Those display settings include the player look and feel, controls, background color, auto-flip and password. Updating a collection is marked as destructive, so Claude asks the user before running the change.